The "Differentiated materials challenge" is an exercise in Claude Academy's "AI Fluency for K-12 Educators" course. Teachers create material they will actually use in a real upcoming lesson, such as a read-aloud with discussion questions, a leveled text, a math station, a visual support, a practice set or a center activity. Its stretch goal is a student-facing-quality product (lesson guide, center, project or worksheet) with clear directions, objectives, scaffolds and a check for understanding. The teacher runs the Description-Discernment loop, describing a request and judging the AI's response, until the product is something they would stand behind.